`anthropic.Timeout`, `anthropic.DefaultHttpxClient`, `anthropic.DefaultAsyncHttpxClient` and `anthropic.DefaultAioHttpClient` are the Anthropic Python SDK's own re-exports for HTTP configuration. In v1, where the SDK's HTTP layer moved from `httpx` to the `httpx2` fork, all four already point at `httpx2` and keep working unchanged. Objects that the application constructs directly from `httpx` and passes to the client, such as a transport, do have to come from `httpx2`.